A general counsel notices that her small team spends long stretches answering one-line chat messages from product managers, and that the replies often run far longer than anyone wanted. She asks how those messages could be sorted faster.

The `is-this-a-problem` skill in the product-legal plugin of anthropics/claude-for-legal, Anthropic's GitHub repository, starts from a view about such messages. It holds that most "quick legal question" Slacks are one of three things. Some are not a problem, and the right move is to say so fast. Some are a real issue that needs a real look, and those get routed. Some look fine but have a trap, and the job is to catch it.

The skill sorts questions in under a minute using the company's risk calibration table. Its goal is speed: "The PM asked at 4:47pm. They want an answer, not a memo."